**Listing admin-chosen plugin marketplaces in Claude Desktop's Organization tab**

The Organization tab of the Directory in Claude Desktop shows plugin marketplaces whose git URLs an admin has configured. This arrived on 2026-06-30 in v1.17377.1, when device management (MDM) was the only way to deliver the list and bootstrap JSON was not supported. A week later, on 2026-07-07, v1.19367.0 let the bootstrap server deliver it per user as well, with the setting labeled beta. The list is an array of objects (`object[]`) held in the key `allowedPluginMarketplaces`.